On returning from leave, Omar, an office manager at a furniture company, faces three chores. He needs to see how competing firms stack up, refresh an internal guide that has gone stale, and work out which of his many meetings and messages need attention first.

All three are things Claude's research feature can do. Research gathers information from the web and from a user's integrations, which are connected sources such as a calendar and email. It can compare business competitors. It can update outdated internal documents with info from the web. It can also help a person prioritize or action items from their calendar and email.

Omar uses research and states each task, for example, "Help me prioritize items from my calendar and email." Research suits this sort of comprehensive gathering, which requires five or more tool calls over 1-3 minutes.